**Five minutes or one hour of idle time**

How long a Claude Code session can sit idle before its cached prompt prefix expires comes down to one of two durations that the API provides, five minutes or one hour. The longer duration carries the cache across longer pauses but bills cache writes at a higher rate than the shorter one. This duration is called the cache's time to live, or TTL.